A strategy analyst at a logistics firm has been asked to find out how other companies are putting autonomous AI systems to work, and she wants data from people who actually run technology teams, not anecdotes. One place to look is Anthropic's article "How enterprises are building AI agents in 2026," published on December 9, 2025. It summarizes the 2026 State of AI Agents Report, which rests on a survey Anthropic ran in partnership with the research firm Material. The survey covered over 500 technical leaders across industries and company sizes, and it asked how their organizations were deploying AI agents and where they saw opportunity ahead. The article gives the headline figures and points readers to the full report for more detail.